Translation quality on a subtitle tool has risen in each of four tuning rounds, and the developer expects the run to continue overnight. After round five it stops and reports. Quality is still climbing, but recorded response time has become clearly worse than the eval's normal variation explains.

This is intended behavior in the `/claude-api hillclimb` workflow, which improves a Claude app against a fixed eval. When the goal is chosen, one metric becomes the target, and every other recorded metric becomes a guardrail: a value that must not regress outside noise. The recommended "until plateau" mode has two exits. One is the target gaining less than a threshold delta for at least three consecutive rounds. The other is any guardrail regressing outside noise, which ends the loop and produces a report even though the target has not flattened.